Deleting a claude.ai chat, file, or project on demand can be done programmatically for Claude Enterprise data, and so can reading chat content, files, and project attachments. The credential matters here, since an Admin API key is not the accepted type. Such calls go to Anthropic's Compliance API with a Compliance Access Key holding the relevant scope.